**Q: `user.bucket` in Claude for M365 telemetry: is that an anonymous user ID I can join on?**

No, it does not identify one person. `user.bucket` is a whole number from 0 to 29 that the add-in computes from a SHA-256 hash of the user's email, and it exists for approximate counts of users. The same email address always gives the same number, but different users can share a number, and the email cannot be worked out from it.

The attribute reaches your OpenTelemetry collector only when users sign in with a Claude account, a Claude for Government sign-in, or through the Enterprise Admin Console. Those sign-ins also send `user.account_uuid` and `user.email` on the per-turn `agent.query` span.